A contractor has just taken over a client's web app and wants browser testing running on it, but she does not know whether anyone configured it earlier. The app also needs some settings and a test login before it can be exercised.

In the Qlane plugin for Claude, the `setup-env` component sets up Qlane testing for a repository. Qlane is the AI QA tool that, by its Claude marketplace listing, runs an app in a browser on every pull request. The listing says `setup-env` finds the repository's Qlane project or creates one, so it covers both an existing setup and a fresh start. It then creates a test target or fixes one. For the target's variables and test credentials, it has the developer enter them on a Qlane page, so the contractor supplies those values there herself.